To check many claims at once without taking any verdict on trust, a workflow can assign each claim its own verifier, run them in parallel, and have a skeptic agent challenge every one before the verdict is counted. This pattern is called fan-out plus adversarial verification. Workflows are started from the Claude Agent SDK with the `Workflow` tool and `allowed_tools`, with progress streamed during the run, and their generated scripts involve `agent()`, `parallel()`, `pipeline()`, phases and structured output schemas. All of this appears in recipe 08 of the Claude Cookbooks' Agent SDK series, on dynamic workflows.